**Q: Before I sit down with it, what actually happens during setup of the Claude for Manufacturing plugin? I'd like to know what to have ready.**

Saying "set us up" runs a skill called `onboarding`. It asks which ERP, CAD, maintenance and document systems your plant uses, and it tests the four that the plugin works with: Microsoft 365, Oracle NetSuite, Infor M3 and Autodesk Fusion. Bring whatever documents you have to hand, since `onboarding` takes them and asks only what they don't answer. It also learns your exports, shift pattern and plant vocabulary.

At the end it hands back three things: a list of anything still missing, the skills that those gaps limit, and the options for connecting every other system you named.